The "Link to the change" line in a Claude Security plugin report names the changed line that takes part in an attack, on a changes or commit scan. The plugin's report spec omits it for hard-coded credential findings, defined as any finding carrying CWE-798, CWE-259, CWE-321 or CWE-671 in `cwe_id` or in `other_cwe_ids`. The changed line it would name is the credential itself, and the JSONL and SARIF outputs already withhold that link.